A fitness app drafts training plans with Claude Haiku 5.5, Claude Sonnet 5.5 or Claude Opus 5, by subscription tier, and eases effort for later check-ins. The company wants to run the app on AWS and must choose how.

Claude Platform on AWS fits. The app relies on per-message effort, a Messages API beta (`mid-conversation-output-config-2026-07-01`) in which an empty `system` message sets `output_config.effort` for later turns. Those three models support it on the Claude API, Google Cloud (Anthropic managed and Google managed), Microsoft Foundry (hosted on Anthropic or on Azure) and Claude Platform on AWS. They are not listed on Amazon Bedrock or Amazon Bedrock (`bedrock-runtime`).

Thinking must stay on: `thinking: {"type": "disabled"}` on Opus 5 and Haiku 5.5, or `{"type": "between_tools"}` on Sonnet 5.5, returns a 400 error. Omit `thinking` or send `{"type": "adaptive"}`.